The brevity rules in the `k12-lesson-plan-creation` output contract are hard requirements for every document the Claude for Teachers skill produces. A paragraph has at most 3 sentences. Bullets are fragments holding one idea each, about 15 words or fewer, and never chain clauses with semicolons. Any section that runs past about half a page of continuous prose must be restructured. Headings are in sentence case, and each instruction lives in exactly one place.